Mei is a student writing her first Mac app with custom video rooms. Her code joins a room as soon as it launches and attaches its event handlers afterwards, and she wants to know the right sequence.

For Zoom Video SDK apps on macOS, the runbook in the partner-built Zoom plugin for Claude gives this lifecycle order:

1. Initialize the SDK client/context and register event listeners.
2. Generate or fetch the session token from the backend.
3. Join the session and establish media streams.
4. Handle participant, media and control events during the active session.

Listener registration belongs in the first step, ahead of both the token and the join, so Mei should move it there. The runbook's decision tree names a listener binding or order issue as one cause of stuck media state.